Months ago, a colleague set up the endpoint that receives the organization's traces, outside of any infrastructure code. A consultant now moving the setup into Terraform wants to manage that existing endpoint without creating a second one.

The Anthropic Terraform provider (public beta) supports importing it. An OpenTelemetry destination, the OTLP/HTTP endpoint that receives workspace spans, is managed by the `anthropic_beta_telemetry_destination` resource, and the `terraform import` command brings in an existing one by its destination ID, which has the form `tdst_...`.

For a resource block such as this one:

```terraform
resource "anthropic_beta_telemetry_destination" "example_beta_telemetry_destination" {
  endpoint_url = "https://gateway.example.com"
  workspaces   = { all = {} }
}
```

the command is:

```shell
terraform import anthropic_beta_telemetry_destination.example_beta_telemetry_destination '<destination_id>'
```

Here `example_beta_telemetry_destination` is only a sample name. The consultant substitutes her own resource name and replaces `<destination_id>` with the ID of the existing destination.